**Q: Claude wrote me a mod, nothing loads, and Claude Code no longer asks about enabling hot reloading. Is that because I dismissed the question a few times?**

Dismissing isn't the cause, because a question you dismiss yourself doesn't count. When Claude writes a mod in an interactive session, Claude Code asks whether to enable hot reloading. If that question ends three times without an answer picked, hot reloading stays off and Claude Code stops asking.

A timeout is one way the question ends like that. If you set `askUserQuestionTimeout` and the time passes before you answer, that ending counts toward the three. The setting applies here because Claude Code asks in the same question dialog that `AskUserQuestion` uses.